Claude Models on Google Cloud (Anthropic managed) lets you call these Admin API endpoints:

* Workspaces: create, get, list, update, and archive on `/v1/organizations/workspaces`.
* External keys for customer-managed encryption keys (CMEK): create, get, list, update, and delete on `/v1/organizations/external_keys`.
* The beta Usage and Cost Analytics API: `/v1/organizations/analytics/usage` and `/v1/organizations/analytics/cost`.
* The legacy Usage and Cost API's usage endpoint: `/v1/organizations/usage_report/messages`.
* Rate limit reads: `GET /v1/organizations/rate_limits` and `GET /v1/organizations/workspaces/{workspace_id}/rate_limits`.
* Telemetry destinations, for sending OpenTelemetry traces to your observability platform.